**Time values in Zoom credentials**

Zoom APIs and SDKs accept more than one kind of credential. The authentication reference in the general skill of the Zoom plugin, a partner-built Claude plugin in Anthropic's knowledge-work-plugins GitHub repository, pairs each of three methods with a use. OAuth 2.0 gives user-authorized access on a user's behalf. Server-to-Server OAuth handles server-side automation in which no user interacts. SDK JWT, a JSON Web Token signature, authenticates the Meeting SDK and the Video SDK. For the last two methods, the reference shows values that concern expiry, and they come from different places.

With Server-to-Server OAuth, the value arrives in the token response. The reference's example response places `"expires_in": 3600` beside `"token_type": "bearer"` and the `access_token` field:

```json
{
  "access_token": "eyJ...",
  "token_type": "bearer",
  "expires_in": 3600
}
```

With an SDK JWT signature, the developer sets the times when generating it. Two fields matter: `exp`, the expiry, and `iat`, the issued-at time. The plugin's reference recommends an `exp` about 10 seconds after generation. Its advice on `iat` is conditional: set it 2 hours in the past if `exp - iat >= 2 hours` is required. Following both recommendations makes the gap between the two fields about 2 hours and 10 seconds, which meets that condition while the expiry stays roughly 10 seconds after the moment of generation.